# Design note: permission boundaries between messaging Claude Code sessions

Cross-session messaging (Claude Code v2.1.224+ on macOS, Linux and WSL 2; v2.1.234+ on native Windows) lets Claude in one session send text to another through the `SendMessage` tool. Permissions remain per-session throughout, and several rules work together to keep them so.

**On the sending side.** Claude is instructed never to ask another session to perform an action that was denied or blocked in its own session, or that its own permission settings would block. If a command was denied in session A, the instruction is to bring that work back to the user, not to ask session B to run it.

**At the receiver's door.** The receiving session tests the message against its own inbound controls. One of three outcomes follows:

| Outcome | Effect |
|---|---|
| Delivered | Claude Code hands the message to the receiving Claude. |
| Held | The message waits until you approve it, or until a later permission mode or settings change allows it. |
| Refused | The message is dropped and not delivered. |

**In the content.** What arrives is plain text. An `@` mention of a file or an MCP resource (a resource exposed by a Model Context Protocol server) is shown to Claude exactly as written, and Claude Code attaches nothing. This holds whether the message starts a new turn or lands during one. The receiving Claude may still open a mentioned path on its own machine with its own tools, as far as that session's permissions allow.

**After delivery.** Whatever the message requests still goes through the receiving session's permission prompts and rules.